**Q: I assumed I should audit role access in my bucket's own region. Is that right for Enterprise Frontier Safeguards on Claude Platform on AWS, and which account should I expect to see?**

Look in `us-east-2`, no matter where the Amazon S3 bucket lives. Open **Event history** in AWS CloudTrail in that region and review the `AssumeRole` calls into the IAM roles created by your Enterprise Frontier Safeguards (EFS, in beta) setup.

Each of those calls should originate from the Anthropic AWS account that your setup file named. Setup files from the Claude Console name account `804820989669`. If a call into those roles comes from some other caller, raise it with your Anthropic account team.